To collect every member of a group from the Claude Platform Compliance API, keep requesting pages until `has_more` comes back `false`, forwarding the prior response's `next_page` untouched each time. The same routine applies to organizations, users, roles, role permissions, groups, projects and project attachments. A damaged token yields HTTP 400 with type `invalid_request_error`, and each endpoint phrases that message in its own way. These endpoints do not page with `after_id` or `before_id`; the parameter that carries the opaque token is `page`.